Three customers license the same warehouse-robot troubleshooting assistant. One reaches Claude through AWS, one through Google Cloud and one through Microsoft. The vendor worries that reusing Claude's earlier reasoning is finished on one cloud and experimental on the others.

Preserved thinking, the feature that determines whether Claude can use a thinking block sent back from an earlier turn, is stable on all of these platforms:

- Claude API
- Amazon Bedrock
- Amazon Bedrock (bedrock-runtime)
- Claude Platform on AWS
- Claude Models on Google Cloud (Anthropic managed)
- Claude Models on Google Cloud (Google managed)
- Microsoft Foundry

So on a supported model such as Claude Opus 5.6 or Claude Haiku 5.5, each deployment sends assistant turns back unchanged. One detail does vary: blocks from some models are tied to an account, and what counts as the account depends on the platform.